Four kinds of readers need four different company descriptions: equity research gets a concise, thesis-oriented one, investment bankers get pitchbook prose, corporate development gets a product-focused account, and sales or business development gets plain language. For that reason the S&P Global plugin's tear-sheet skill forbids copying the S&P Capital IQ company summary word for word and has Claude use it only as raw material. This is Rule 11 among the skill's Content Quality Rules in anthropics/financial-services.